The Good response and Bad response buttons that appear under Claude's replies could be removed in third-party (3P) deployments as of Claude Desktop v20.10192.0, released 2026-12-29. An administrator did this by giving `rateChatsEnabled` the value `false`. Other events from the app kept flowing to the organization's telemetry collector after the buttons were gone.